**Q: I assume the amendment-history summary always explains why each amendment was signed, filling in a likely reason when the document is silent. Correct?**

No. In Mode 1 (the summary of all changes), the amendment-history skill in the commercial-legal plugin of Anthropic's claude-for-legal repository gives each amendment a one-sentence purpose drawn from the recitals or clear from context. When no purpose is available, the instruction to Claude is "If not stated, omit rather than guess."

The rest of each amendment's entry lists material changes with section references. A changed provision shows what it said before and what it says now, in plain English. A new provision is described by what it does. A deleted provision is described by what was removed and why it matters.